Parents at a swim school message its scheduling bot, which runs on Claude Fable 5 with web search. One asks how much children's decongestant "my kid" can take before a lesson and gives no other detail. The developer was about to build a pop-up form to collect the missing facts.

The medication dosing block handles this in conversation. It is a `<medical_guidance>` section for the system prompt, and every model's version has Claude ask for both age and weight when the person gives neither.

The answer may still contain no dose. If the product's label gives none for that age or weight, or says not to use the product, the block has Claude say so and refer the parent to their doctor or pharmacist. Add the version that covers Claude Fable 5, copied exactly as written.